# Briefing memo: what to know before trialing Managed Agents

**To:** the engineering lead
**Subject:** status, spend control and visibility in Claude Managed Agents

**Status.** Requests need the beta header `managed-agents-2026-04-01`. The session viewer, the Claude Console tool for inspecting what an agent did, is always on with Managed Agents. It is in beta on every model, both on the Claude API and on Claude Platform on AWS.

**Data handling.** The endpoints `/v1/agents`, `/v1/sessions` and `/v1/environments` are not eligible for zero data retention (ZDR). The single exception is self-hosted Managed Agents under Legacy ZDR. HIPAA eligibility is absent as well, across every Managed Agents sub-feature. A session is a stateful resource, and its transcript stays until we delete it.

**Spend control.** We should not build a watcher that checks usage and kills expensive sessions. The supported approach is a session budget, which is a hard dollar cap enforced at public list rates. Anthropic's platform keeps pricing the session's consumption as it runs; when the list cost reaches the cap, each thread is paused before it makes another model request. The budget's amount is given in cents, so "500" sets a $5 cap.

**Visibility.** For easier debugging during the trial, I suggest adding logging instructions to each agent's system prompt. They ask the agent to sum up the steps it carried out and the results it found, which gives us its own account of the work to read when a session surprises us.